Priya's onboarding script registers each team's cloud bucket with Anthropic, and when a call fails it logs only "400". That number tells her little, because several different problems share it.

She is calling Create External Storage in the Claude API (`POST /v1/organizations/external_storage`), a beta endpoint that requires `efs-2026-10-01` in the `anthropic-beta` header. External Storage is a bucket in the organization's own cloud account, to which Anthropic writes inference data from each attached Workspace. When the call fails with one of the endpoint's own errors, the response body carries the specific code, such as `unsupported_region`, at `error.details.error_code`. With the body saved to a file, she can read it like this:

```bash
jq -r '.error.details.error_code' response.json
```

Her script should also keep a fallback branch, since this endpoint can return the general HTTP errors that any method can return.